A Zoom RTMS app has to notice when joining a media stream fails and tidy up when the stream ends. A nonzero `reason` at join confirmation marks a failure in the pattern from the partner-built Zoom plugin's RTMS SDK quickstart (anthropics/knowledge-work-plugins). On leaving, the pattern deletes the client stored under the stream's ID, and as an optional step for unexpected disconnects it schedules a reconnect with `setTimeout` after 2000 ms. The `@zoom/rtms` callbacks involved are `client.onJoinConfirm` and `client.onLeave`.

```javascript
client.onJoinConfirm((reason) => {
  if (reason !== 0) console.error(`Join failed with reason: ${reason}`);
});
client.onLeave((reason) => {
  clients.delete(streamId);
  // optional, only after an unexpected disconnect:
  // setTimeout(() => reconnect(), 2000);
});
```